A records clerk at a small clinic has old charts that exist only as blurry scans. She asks whether an extraction tool can recover the parts that the text-recognition software garbled.

For the clinical-note-extract skill in Anthropic's anthropics/healthcare repository, the answer is no. Its `failure-modes.md` lists OCR and scanned-document quality among the things the skill does not solve. OCR is the step that turns a scanned page into text, and if the input is a low-quality scan, extraction quality is bounded by OCR quality.

The skill does say how to handle an unreadable passage. Illegible spans should be flagged this way:

```
null_reason: "mentioned_unclear"
```

This follows the skill's general approach, in which absent values are explicit nulls with a reason and never guesses. The clerk can use the flag to see which fields were illegible.